Tomás inherited a set of automation jobs from a colleague who left the university's research computing group. Several jobs call `/v1/organizations/tunnels` on the Claude API, and he wonders whether those calls are out of date or already broken.

They are superseded but still available. The Claude Tunnels API at `/v1/tunnels` supersedes the Admin API endpoints at `/v1/organizations/tunnels`, and the older endpoints remain available during a migration window. His jobs can keep using them in that window while he moves to the newer paths.

The replacement has its own conditions. The Tunnels API is in research preview, may change without a deprecation period, and requires a beta header:

```http
GET /v1/tunnels
anthropic-beta: mcp-tunnels-2026-06-22
```

Tomás searches the jobs for `/v1/organizations/tunnels` and plans to move each one to the Tunnels API, adding the header as he goes.